The intake in the `international-expansion` skill, part of the employment-legal plugin in Anthropic's claude-for-legal repository, asks what roles a company is hiring abroad and explains why: "a sales rep closing deals creates different legal exposure than an engineer writing code." It also invites the user to answer only what they can, noting that gaps in the answers are themselves useful data.